# Questions and answers: motion and backgrounds in Anthropic's frontend design skill

These answers concern the `<frontend_aesthetics>` prompt that Anthropic published on November 12, 2025 in "Improving frontend design through Skills." A skill is a document of instructions that Claude loads on demand, and this prompt can be loaded as one.

**Which animation tools does the prompt prefer?**
For HTML it tells Claude to prioritize CSS-only solutions. For React it says to use the Motion library when available.

**Does it ask for as many animations as possible?**
It asks for animations for effects and micro-interactions, but it directs attention to high-impact moments. The prompt holds that a single well-orchestrated page load with staggered reveals, using `animation-delay`, creates more delight than scattered micro-interactions.

**What should replace a solid background color?**
The instruction is as follows:

```
- Backgrounds: Create atmosphere and depth rather than defaulting to solid colors. Layer CSS gradients, use geometric patterns, or add contextual effects that match the overall aesthetic.
```

**What changed in Anthropic's examples?**
Anthropic ran the same prompts without and with the skill. A blog layout that had default system fonts on a flat white background came back with an editorial typeface, atmospheric depth and refined spacing. A SaaS landing page traded its Inter font, purple gradient and standard layout for distinctive typography, a cohesive color scheme and layered backgrounds. Motion appears in the admin dashboard example, where standard UI components with minimal visual hierarchy gave way to bold typography, a cohesive dark theme and purposeful motion.